How a temporary spend cap raise is undone depends on what the Claude Enterprise member had before the incident. Someone with their own per-user override gets the recorded value written back after the incident closes. Someone who had no override of their own should have the temporary one removed. That removal is a Spend Limits API request that names the override's ID and needs the `write:spend_limits` scope on an Enterprise Admin API key:

```
DELETE /v1/organizations/spend_limits/{spend_limit_id}
```